Maribel Hossain reviews dozens of small fixes a day, and she finds herself scrolling past introductions and running commentary to reach the part of each reply that tells her what happened. She wants the answer first, without Claude cutting corners on the actual task.

Claude Code 2.1.237 added a built-in output style for this, named "Concise". With it selected, Claude leads with results and skips the preamble and the narration. The changelog for that release says Claude does the work just as thoroughly under this style.

Maribel does not need to install anything, because the style ships with Claude Code from 2.1.237. She runs `/config`, finds the Output style entry, and chooses "Concise" there.